A solo developer of a knitting-pattern app calls `GET /v1/organizations/ip_allowlist` with a hand-written HTTP request, gets "not found", and assumes the URL is wrong. On the Admin API's IP allowlist endpoints (beta), a 404 has several possible causes:

- The header `anthropic-beta: admin-ip-allowlist-2026-10-22` is missing.
- The access token lacks the `org:admin` scope.
- The credential doesn't match the organization type.
- The account is an individual Claude Console account, which must set up an organization first.
- The organization can't use these endpoints.

The developer resends with the header and a credential suited to the organization, such as an `org:admin` access token for Claude Console or an Enterprise Admin API key for Claude Enterprise. If that still fails, Anthropic support is the next step.

An organization that a cloud platform manages gets 403 or 404, because the endpoints aren't available there.